`aws-external-anthropic:GetEnvironment` grants four read routes on Claude Platform on AWS, where access is controlled through AWS IAM:

```text
GET /v1/environments/{id}
GET /v1/environments/{id}/work
GET /v1/environments/{id}/work/{work_id}
GET /v1/environments/{id}/work/stats
```

The first route reads the environment itself, and the other three read its work items and work stats. One GET route under the same path falls outside this action. `GET /v1/environments/{id}/work/poll` belongs to `ProcessEnvironmentWork`, so holding `GetEnvironment` does not authorize polling for work.